**Q: Most flagged messages load fine through the Safety Cases API, but a handful return 404. Should I treat those as permanently missing?**

Not right away, because this error can be temporary. Check the failing request against the limits on message reads (requests to read a flagged message), then try it again later. If the message remains unreadable, investigate it another way, such as its Transcript in the workspace's Case bucket or your own logs.

Two explanations for a lasting 404 apply on Claude Platform, Claude Platform on AWS, and Claude Models on Google Cloud (Anthropic managed) alike. The message may have expired or stopped being flagged, or it may not be listed in any of your Safety Cases. Each platform has further possible causes of its own.